# Design note: the reach of a saved API key in Claude Science

Claude Science plugins in Claude can use an API key that you save for a site they rely on. The key's reach is narrow, and this note lays out the boundaries.

**Which requests carry it.** Anthropic stores the key securely. It is added to the requests that your plugins are allowed to make to that particular site, and to no other requests.

**Which code and chats get it.**

| Setting | Saved key used? |
| - | - |
| Code in the cloud, in your own chat that isn't shared | Yes |
| A shared chat | No |
| Code on your own compute, such as a connected server, lab machine, or cluster | No |
| Code in the new version of projects (beta) | No |

**Interaction with allowed websites.** When the site is among your allowed websites in **Settings > Capabilities**, remove it from there so that Claude can use the key. On Team and Enterprise plans, that removal is a request to an Owner. There is a trade-off: after the entry is gone, code that isn't part of your plugins may no longer reach the site.

**End of life.** Replacing and removing keys both happen in **Settings > Capabilities > Credentials**. Removal affects what Claude has saved and doesn't touch the key at the site. The site continues to treat a removed key as valid until you revoke it there, so fully retiring a key takes two actions, one in Claude and one at the site.